A resource name and a credential are not enough to finish a Microsoft Foundry setup for Claude Desktop on 3P, because the app also needs the names of the model deployments in Foundry. In the in-app configuration window, add at least one **Model list** entry under **Models**, using the Microsoft Foundry deployment name. In configuration-key terms, the list of deployment names that must be supplied is `inferenceModels`.